**Questions and answers: a Claude plugin for scientific illustrations**

*Does the Claude Marketplace list a plugin for scientific illustrations?*

Yes. The Claude Marketplace on claude.com has a plugin entry named BioRender, and scientific illustrations are the subject that its description names.

*What does the BioRender listing say that the plugin is for?*

According to the listing, it serves two purposes: creating scientific illustrations and accessing them. The exact wording is "BioRender MCP server for creating and accessing scientific illustrations".

*What kind of component is it?*

The marketplace files BioRender among its plugins, and the description calls it an MCP server. The abbreviation refers to the Model Context Protocol, through which a server offers tools or content to an AI application.

*Where can the entry be found?*

The BioRender page is at https://claude.com/marketplace/plugins/biorender.

*Which link on that page is for adding the plugin?*

Below the plugin's name and its one-line description, the BioRender page shows a link labeled "Add to Claude". Following that link opens a new tab.